**I rewrote my system prompt and reran my Claude app's eval as `v1`. The score moved, but where do I write down why I made the edit so the report shows it?**

Put it in `change.md` inside the `v1/` directory. In evals built with `/claude-api build-eval`, every non-baseline variant (any evaluated version after `baseline`) should include this file, which explains what changed and why.

Write the opening carefully: the first non-heading line becomes the variant's one-line description. A Markdown heading above it is skipped for that purpose.

Without `change.md`, the report's Harness Changes panel, which shows edits to the app's prompts, tools or code, has no rationale. A reader sees that a metric moved but not what caused it.